**Q: When the privacy-legal plugin writes a PIA, what does it ask the product team about possible harms?**

The pia-generation skill, part of the privacy-legal plugin in Anthropic's claude-for-legal GitHub repository, runs an intake conversation before it drafts a Privacy Impact Assessment (PIA). Under the heading "What could go wrong" it has four questions for the product team:

- If this data leaked, what's the harm to the person?
- Could this data be used to discriminate, even accidentally?
- Would users be surprised this is happening?
- Is there an opt-out? Should there be?

These come alongside other intake topics such as what the feature is, which fields it touches, and who can see the data. The intake can be conversational; it is not meant as a form to send to the team.